Five types of document let Claude see what a company's AI governance looks like on paper. They are the AI or acceptable use policy, an earlier impact or risk assessment (a rough one is welcome), the main vendor AI agreements or addenda, an inventory or register of AI systems (a spreadsheet counts), and a list of approved or prohibited tools or a tiered approved vendor list. The user says which exist and shares what they can. These are the "seed documents," requested over 3-4 minutes in Part 5 of the cold-start-interview skill of Anthropic's ai-governance-legal plugin, in the claude-for-legal repository.